Jun, a systems administrator with years of Bash habits, uses a lab machine that runs Claude Code v2.1.250. Pressing `Ctrl+W` in the prompt removes only the previous word, and he wants it to wipe everything back to the last space.

For that version, the `keybindingFlavor` setting is the answer. In Claude Code v2.1.238 through v2.1.260, setting it to `"readline"` made `Ctrl+W` delete back to the previous whitespace instead of only the previous word. It can go in any settings file, such as `~/.claude/settings.json`:

```json
{
  "keybindingFlavor": "readline"
}
```

After an upgrade the line stops mattering. Since v2.1.261 the key is deprecated and has no effect, because the prompt's word-editing keys always follow readline conventions, as in Bash. Claude Code still accepts it, so Jun's file remains valid.